Uploading a file, adding context or iterating shapes a single Claude response. Setting up a Project, writing a CLAUDE.md or scheduling a workflow is configuration, and it carries into all later responses with less effort from the user. What separates the two groups is how long the effect on your interactions lasts, a property called durability. Anthropic's AI fluency research arranges all such shaping options from in-the-moment to configured along that property and names the result the Description spectrum.